**Briefing: the March 2026 notes on Zoom RTMS signaling**

RTMS, as implemented by hand in the partner-built Zoom plugin's manual WebSocket example (anthropics/knowledge-work-plugins), separates control from data. Control messages use the signaling WebSocket, and the example's March 2026 notes mostly concern that channel.

**Background.** Signaling has a small vocabulary for events and state. EVENT_SUBSCRIPTION, `msg_type` 5, goes from client to server to subscribe to events. In the other direction, EVENT_UPDATE (6) delivers event notifications, STREAM_STATE_UPDATE (8) reports a changed stream state, and SESSION_STATE_UPDATE (9) reports a changed session state.

**Camera events.** The notes introduce PARTICIPANT_VIDEO_ON = 8 and PARTICIPANT_VIDEO_OFF = 9 as new events that show which participants currently have camera streams available for subscription. These numbers coincide with the two state messages but live in a different field. The example reads them as the event type inside an EVENT_UPDATE message:

```javascript
const eventType = msg.event?.event_type ?? msg.event_type;
```

**Individual video.** Getting a single participant's camera takes two steps. The video media handshake must use `VIDEO_SINGLE_INDIVIDUAL_STREAM`, and the client then sends VIDEO_SUBSCRIPTION_REQ (28) on signaling with `user_id`, `subscribe: true` and a `timestamp`. The matching response is VIDEO_SUBSCRIPTION_RESP (29). One limit applied as of March 2026: only one individual participant video stream was supported at a time, and a new subscription replaces the previous one.

**Clean shutdown.** A backend can end a stream itself with STREAM_CLOSE_REQ = 21, paired with STREAM_CLOSE_RESP = 22. The example's request holds two fields, `msg_type: 21` and the `rtms_stream_id`, and it is sent on the signaling socket.